**When is the "where does the time go" phase finished? I've got pages of notes on our Claude API pipeline and no sense of what the deliverable is.**

You are done when you can name the largest term of the latency equation, meaning the component that contributes most to a task's wait, and show the evidence for that choice.

The answer might be a long prompt read again on every call, many model calls in one loop, slow tools between calls, or output that is mostly thinking. Evidence can come from your timing logs, your code, or a timed baseline run, which is billed. Match your wording to what you have: seconds come only from timing, so a conclusion drawn from code alone should read as an estimate.